The `skills` and `callable_agents` fields of the `agent.yaml` manifests in Anthropic's `anthropics/financial-services` repository accept file references that the deploy script resolves before calling `POST /v1/agents`:

```yaml
skills: [{from_plugin: ../../plugins/agent-plugins/<slug>}]
skills: [{path: ../../...}]
callable_agents: [{manifest: ./subagents/x.yaml}]
```

`from_plugin` uploads every `skills/*` under that directory and yields `[{type: custom, skill_id: ...}, ...]`. `path` becomes `skills: [{type: custom, skill_id: <uploaded-id>}]`. `manifest` names a subagent's file and becomes `callable_agents: [{type: agent, id: <created-id>, version: latest}]`.